**Order of operations for enabling file copying on Kubernetes?**

*Self-hosted Claude Managed Agents. I want attached files and outputs to move in and out of our sandbox pods. What comes first?*

First, build every sandbox image, your own included, with the scripts and `ant` version in your release's archive. With an earlier image, new sandbox pods can't run any session.

Then work in the top directory of the archive for the release that you're running:

1. Set `$REGISTRY`, `$TAG`, and `$PLATFORM` as you did for the other images.
2. Build and push the `cma-filesync` image.
3. In each environment's sandbox values file, set `sandbox.files.enabled` to `true` and size `sandbox.workspace.size`.
4. Upgrade the sandbox chart for each environment.

Start a new session to use copying.